**Workers move unchanged, the advisor moves out**

Under the older `coordinator` type of Claude Managed Agents (beta), delegates and an advisor (a model the agent consults mid-turn) shared one `agents` list. The newer type separates them. Delegates keep their existing form, whether ID string, agent reference or `self`, and go under `subagents.predefined_agents`. The advisor gets a member of its own. Where the old list held an advisor and nothing more, the agent works alone and the `multiagent_20261001` block reads, with the advisor's model in place of `...`:

```python
{
    "type": "multiagent_20261001",
    "advisor": {"type": "enabled", "model": ...},
    "subagents": {"type": "disabled"},
    "workflows": {"type": "disabled"},
}
```